**Q: A colleague told me every MCP server has to implement OAuth. True?**

A: No. Authorization is optional for Model Context Protocol (MCP) servers. It is strongly recommended, though, in five situations:

- The server works with user-specific data such as emails, documents, or databases.
- You need to audit who performed which actions.
- The server grants access to its APIs that require user consent.
- You're building for enterprise environments with strict access controls.
- You want to rate-limit or track usage per user.

If one of these describes your server, MCP authorization, which follows OAuth 2.1, lets only permitted users reach its endpoints. That OAuth flow applies to HTTP-based transports, while stdio servers should take credentials from the environment.